**A terminal command that isn't there**

Marco already uses the `gh` CLI every day at a logistics company on a Claude Enterprise plan. A friend told him he could link GitHub to Claude Code cloud sessions by typing `/web-setup`, but the command doesn't appear in his terminal.

The command is hidden because his organization's Quick setup setting is off, which is the default on Team and Enterprise plans. Once an Owner turns on the **Quick setup** toggle at **Organization settings > Claude Code**, three things change for members:

* They can connect GitHub with `/web-setup`, which sends the local `gh` CLI token to their Claude account.
* Browser onboarding skips the prompt to install the Claude GitHub App.
* Browser onboarding creates the **Default** cloud environment for them instead of showing the environment form.

Marco's next step is to ask an Owner to enable the setting.